**Q: So Claude decides to use my `deploy` tool. What signal does my program get, and how do I avoid stalling everything while the deploy grinds away?**

The session stream in Claude Managed Agents (beta, header `managed-agents-2026-04-01`) emits an `agent.custom_tool_use` event carrying the tool's `name`, the call's `id` and its `input`. With async tools turned on for the session, start the work in the background. In Python, inside your `for event in stream:` loop:

```python
if event.type == "agent.custom_tool_use" and event.name == "deploy":
    threading.Thread(target=deploy, args=(event.id, event.input)).start()
```

Here `deploy` is your function, which runs the deployment and sends a `user.custom_tool_result` for that `id`. The loop is then free to send another `user.message` and keep reading the stream. This code doesn't check the call's permission outcome, so use it only with tools on `always_allow`.